**Session resources: how GitHub repositories reach a Claude Managed Agents session**

A repository is mounted as a *session resource* in Claude Managed Agents, so it is declared when the session is created. In the Go SDK, the `Resources` field of `anthropic.BetaSessionNewParams`, passed to `client.Beta.Sessions.New`, is a slice of `anthropic.BetaSessionNewParamsResourceUnion`. An element describes a repository when its `OfGitHubRepository` member points to an `anthropic.BetaManagedAgentsGitHubRepositoryResourceParams` value.

That struct carries three pieces of information. `URL` identifies the repository, `MountPath` gives the path at which it is mounted, and `AuthorizationToken` holds the GitHub token. `MountPath` is wrapped in `anthropic.String`, while the other two are plain strings.

```go
docsRepo := anthropic.BetaSessionNewParamsResourceUnion{
    OfGitHubRepository: &anthropic.BetaManagedAgentsGitHubRepositoryResourceParams{
        URL:                "https://github.com/org/docs",
        MountPath:          anthropic.String("/workspace/docs"),
        AuthorizationToken: "ghp_your_github_token",
    },
}
resources := []anthropic.BetaSessionNewParamsResourceUnion{docsRepo}
```

Nothing limits the slice to one element. A session that needs two codebases gets two `OfGitHubRepository` entries, and each states its own URL, mount path and token. Paths such as `/workspace/frontend` and `/workspace/backend` give each repository its own location.

The token on the resource is distinct from the credential for the GitHub MCP server. That credential is kept in a vault, a store of MCP server credentials, and the session receives it through `VaultIDs`. A session that mounts a repository and also uses the GitHub MCP server therefore sets both `Resources` and `VaultIDs`.

Once the session exists, each resource has an ID, which can be read back by listing:

```go
listed, err := client.Beta.Sessions.Resources.List(ctx, session.ID, anthropic.BetaSessionResourceListParams{})
if err != nil {
    panic(err)
}
fmt.Println(listed.Data[0].ID)
```